An enablement manager at a consulting firm is writing training material and wants to see what people actually ask Cowork to do and what comes back. The activity log she was given shows timings and token counts but no text.

Content capture in Cowork monitoring decides this. On Team and Enterprise plans, the content capture settings choose which content the exported OpenTelemetry events carry in addition to metadata. There are five categories, and three of them are:

* `userPrompts`: user prompt text
* `assistantResponses`: model response text
* `toolDetails`: the arguments a tool was called with, plus related details such as a failed tool's error text

Her admin can use the optional **Content capture** field under **Organization settings > Data and privacy**, then start a new session. On Claude Desktop 1.17377 or later, events carrying prompt text also carry response text by default, even without `assistantResponses`.